**Deploying an organization's plugin so its mods run first**

Say your organization keeps a plugin marketplace at `/opt/acme/claude-plugins` and wants its `acme-guard` plugin's mods to run ahead of user-installed mods in Claude Code, with the built-in guard still in place. Register the directory as a marketplace, enable the plugin, and list it together with `sec-default@builtin`. In `managed-settings.json`, those steps map to `extraKnownMarketplaces`, `enabledPlugins`, and `prependPlugins`:

```json
{
  "extraKnownMarketplaces": {
    "acme-tools": {
      "source": { "source": "directory", "path": "/opt/acme/claude-plugins" }
    }
  },
  "enabledPlugins": { "acme-guard@acme-tools": true },
  "prependPlugins": ["acme-guard@acme-tools", "sec-default@builtin"]
}
```